**Q: Am I reading this correctly: Anthropic's process-optimization skill treats passing work from one person to another as a form of waste?**

Yes. In Anthropic's Operations plugin, the process-optimization skill lists handoffs among its five kinds of process waste, alongside waiting, rework, over-processing and manual work. Its stated reason is that "Each handoff is a potential point of failure or delay". Handoffs appear in other steps of the skill's framework as well. Claude is told to document every handoff when mapping the current process, and "Reduce handoffs" is one of the instructions for designing the future state. The instruction there is to reduce handoffs, while "eliminate" is the word applied to unnecessary steps.